A desktop app for translating subtitles lists the message batches, grouped jobs sent to Claude, that a studio has submitted. Loading them with blocking calls freezes the window, and the developer was about to manage a background thread by hand.

The asynchronous client in the Anthropic Java SDK covers this. Calling `client.async().messages().batches().list()` returns a `CompletableFuture<BatchListPageAsync>`. On that page, `autoPager()` fetches more pages as needed and returns an `AsyncStreamResponse`, which is consumed by handing a callback to `subscribe`:

```java
import com.anthropic.models.messages.batches.BatchListPageAsync;
import java.util.concurrent.CompletableFuture;

CompletableFuture<BatchListPageAsync> pageFuture = client.async().messages().batches().list();

pageFuture.thenAccept(page -> page.autoPager().subscribe(batch -> {
    System.out.println(batch);
}));
```

The callback receives each batch across all pages. This differs from the synchronous client, where `autoPager()` is processed as an Iterable in a `for` loop or as a Stream.